While drafting next year's costs for a dental-lab order tracker, an engineering manager weighs moving the coding agent from Claude Opus 5.5 to Claude Fable 5.2. She plans to keep the middle setting and expects a flat bill.

The setting is effort, the per-request level on Claude Platform that trades cost for intelligence, and a shared level name does not mean a shared price. On Anthropic's internal agentic-coding benchmark, Claude Opus 5.5 at its default `medium` cost $0.84 USD per attempt, under two thirds as much as Claude Fable 5.2 at `medium`.

The Claude Fable 5.2 result is a single run with one attempt per task, and 369 of 370 tasks were scored after a setup-check failure. Claude Fable 5.2 also defaults to `high` on the Messages API, so she has to set `medium` explicitly when testing the switch on her own tasks.